**Q: Can my pipeline activate the bucket the second Terraform exits and then wipe its working directory? This is for Claude customer-owned storage on Google Cloud.**

Change both parts of that plan. After applying `customer-bucket-setup-gcs.tf` for Enterprise Frontier Safeguards (beta), allow 10 minutes for the grants to take effect. Then activate the bucket through the Admin API or, if you're working in the Claude Console, click **Test setup** and wait for **Ready**. In Python, activation takes the ID of your External Storage, Anthropic's record of the bucket:

```python
client = anthropic.Anthropic()

storage = client.beta.organization.external_storage.activate(
    "estrg_01SDCCSbTxrXDpWc1phhtcfK"
)
```

Don't wipe the directory: keep the whole Terraform folder, and save the full `terraform apply` command. Once the test passes or the bucket is activated, the Claude Console doesn't show that command again.